A museum kiosk answers visitors' questions with Claude, using a long system prompt about the collection. The first visitor each morning waits noticeably for a reply to begin, so staff have started typing a throwaway question at opening time.

Cache pre-warming replaces that habit. Claude's prompt cache stores a prompt prefix for reuse, and pre-warming loads a system prompt or tool definitions into it before a user triggers a real request. This can reduce the cache-miss latency penalty on the first interaction, lowering time-to-first-token (TTFT), the delay before output starts. At startup the kiosk sends a Messages API request with `max_tokens: 0`, a `cache_control` marker on the system prompt block, and a placeholder user message such as `"warmup"`. The entry still expires, after 5 minutes by default, so longer gaps need repeated pre-warming or the 1-hour duration.